A parser for raw Claude usage JSON should expect `null` for ungrouped dimensions: group by model, and `actor`, `workspace_id` and `api_key_id` hold no value in the row's `group` object. Beside `group`, each row has `starting_at`, `ending_at` and `usage`. The rows sit in `data`, next to `has_more` (true or false), `next_page` (for example `page_V2mQ4dkt9HcbX3pLr...`) and the timestamp `data_refreshed_at`. That is the response of `GET /v1/organizations/analytics/usage`, an endpoint of the beta Usage and Cost Analytics API.